Get Activity Summaries and List User Activity are two organization analytics endpoints in the Claude API beta reference. Get Activity Summaries returns organization-wide activity summaries for a date range. List User Activity works at a finer grain, returning per-user activity for a given day with cursor-based pagination.

```
GET /v1/organizations/analytics/summaries
GET /v1/organizations/analytics/users
```